**Q: My long Managed Agents session seems to have summarized its context. Is there an event for that, and can I read the summary from it?**

There is an event, but it doesn't contain the summary. In Managed Agents (beta, Claude API), `agent.thread_context_compacted` indicates that context compaction, meaning summarization, occurred during the session. Apart from `type`, it carries only two fields: `id` and `processed_at`, the timestamp when compaction was processed. No content field comes with it.

To find out whether and when compaction happened, filter the List Events endpoint:

```
GET /v1/sessions/{session_id}/events?types[]=agent.thread_context_compacted
```

Results are ordered by `processed_at`, chronologically by default, so the list gives you the times at which compaction occurred.